The owner of a small online shop has spent several Cowork sessions on product descriptions, shipping rules and a newsletter. All three are unfinished, and she cannot tell what deserves attention first. She wants next steps that reflect the work already done.

The `make-plan` skill, part of the Cowork Memory plugin, creates a work plan using memory context from past sessions. Cowork Memory provides persistent memory across Cowork sessions, and `make-plan` draws on that stored context when laying out the work. The skill is meant for requests such as "make a plan", "what should we do next", "plan this out", "give me a roadmap" and "help me prioritize". Since her difficulty is choosing among three open efforts, the shop owner might say "help me prioritize", or ask for a roadmap if she wants the longer view.